**If I keep one ordinary tool loaded, may I defer the tool search tool?**

*Trying to go as lean as possible on the Claude API.*

No. Two rules apply to `defer_loading`, and your plan meets only the first:

1. At least one tool in the request must stay non-deferred.
2. The tool search tool itself must never be deferred.

Breaking the first rule by setting `defer_loading: true` on every tool returns `At least one tool must have defer_loading=false`. The fix is to remove `defer_loading` from at least one tool. Whichever other tools you choose to defer, leave the flag off the tool search tool.